Pinned to the wall of a small studio that makes a crossword-hint app is a printout of Anthropic's per-token price table. The app calls Claude through Amazon Bedrock, a second build is being tried on Claude Models on Google Cloud (Google managed), and the developer has been using the printout to budget for both.

Each of these platforms is partner-operated, meaning that the cloud provider sends the invoice, and each provider publishes the official prices for its own platform. The pages to budget from are:

- Amazon Bedrock, published by AWS: aws.amazon.com/bedrock/pricing/
- Claude Models on Google Cloud (Google managed), published by Google: cloud.google.com/vertex-ai/generative-ai/pricing#claude-models

The developer should take the Bedrock build's figures from the AWS page and the trial build's figures from the Google page.